While patching the Anthropic SDK for Python, Omar, a data engineer, faces three testing chores. One test needs an environment variable set, another should run over several inputs, and a third should be skipped under a certain condition. He is about to write his own helpers for all three.

The CLAUDE.md contributor guide in the `anthropics/anthropic-sdk-python` repository tells contributors to use pytest's own tools, and it names three:

- `monkeypatch.setenv`, which sets an environment variable for a test
- `pytest.mark.parametrize`, which runs one test with several sets of values
- `pytest.mark.skipif`, which skips a test when a condition holds

Each of Omar's chores maps onto one of them, so he needs no custom helpers. He combines them with the shared `client` and `async_client` fixtures from `tests/conftest.py`, which the same guide asks tests to use.